**Anthropic hands me Access Transparency events. Do I just have to trust that they stay the same over time?**

You can check that yourself. Claude Platform has a transparency log for Access Transparency that lets your organization cryptographically verify that no event was removed or altered after it was committed to your log. The Compliance API serves the two ingredients: signed checkpoints, which are short statements committing to the log's contents, and Merkle proofs, which tie an event or an earlier checkpoint to a signed checkpoint. The guarantee begins at the moment an event is committed to the log. The feature is in beta, so its endpoints and response shapes can change, and any verification code you write may need updating during the beta.